An engineering manager named Priyanka is writing a short internal guide for new hires. For every add-on that her team uses with Claude, she wants one line saying what it does and the exact names of the tools it brings. She has reached the one that pulls in current documentation.

That add-on is Context7, and its Claude marketplace listing, at claude.com/marketplace/plugins/context7-connector, shows two entries under the heading "Tools." The first is `resolve-library-id` and the second is `query-docs`. Both names are written in lowercase with hyphens.

For the description line, Priyanka can draw on the same listing, which says that Context7 fetches up-to-date code examples and documentation into the context of an LLM (large language model). Her finished entry reads: Context7, current docs and code examples, two tools, `resolve-library-id` and `query-docs`.